The weekly marketing briefing that Adam Ward built with Claude Code for Anthropic's sales reps became useful, by his account, when recipients started sharing feedback and each correction became an explicit rule for Claude. Ward, a field marketer, made this the fourth best practice in his August 24, 2026 article: use feedback to improve the prompt, and fold in each correction as an explicit rule.